**Tool name length in Anthropic's connector directory**

Tool names in an MCP (Model Context Protocol) connector submitted to Anthropic's directory are limited to 64 characters or fewer. A name of exactly 64 characters is within the limit, and one of 65 is over it. The limit is one of the directory's tool design rules, which apply to every tool the server exposes, so an author preparing a submission checks each name.